Hook examples from Anthropic's DevRel team are kept in `claude-code/hooks/`, each in its own folder, and real `CLAUDE.md` files with commentary are in `claude-code/claude-md/`. Anyone after a sample `settings.json` looks in `claude-code/settings/`, while complete personal setups are in `claude-code/workflows/`, split by person or workflow. Mods have `claude-code/mods/`. Reusable skills missing from the official marketplace sit one level up, in `skills/`. This is the layout of the GitHub repository anthropics/claude-code-playground.